Spring.new, which uses Claude on Google Cloud's Vertex AI to build applications from natural language prompts, targets the development backlog for internal tools. Marketing needs dashboards, sales wants lead management systems and operations requires workflow automation. Anthropic's customer story says most teams go without the tools they need or put together spreadsheet workarounds. CEO Amitay Gilboa described the problem this way: "Business teams want their tool by end of day, then R&D tells them it takes three months."